A homework helper for secondary school students has just been given internet access, and the developer's logs look suspicious. A student said hello, asked for the quadratic formula, then asked for poem ideas, and no lookup happened. The developer suspects broken configuration.

This is expected behavior for the Claude web search tool. With `web_search` in a Messages API request, `claude-opus-5-6` answers directly when the request draws on stable knowledge. That covers established facts, math, science fundamentals and coding concepts. It also covers creative writing and brainstorming, analysis of content already provided in the conversation, and conversational turns or greetings.

All three logged messages fall in those groups, and feedback on a pasted essay would too. A better check of the setup is a question about recent news or an explicit request to look something up. If the product needs more frequent searching, the system prompt can encourage it.